**`work.stats` and the key it uses**

`client.beta.environments.work.stats(environment_id)` returns queue stats for a Claude Managed Agents self-hosted environment (beta) in the Python SDK. Call it from your own machine with `ANTHROPIC_API_KEY` set to your Claude API key; the environment key, which belongs to the worker, is not the credential for this request.

```python
client = anthropic.Anthropic()

stats = client.beta.environments.work.stats(environment_id)
print(f"workers_polling={stats.workers_polling}")
```

A `workers_polling` value of 1 or higher confirms a connected worker.